When a Claude response comes back marked as paused rather than finished, a flashcard app's agent code injects a user message saying "please continue". The developer wonders whether that invented turn is necessary.

The subagent loop in Anthropic's orchestration mode example (Claude API, Python SDK, `claude-opus-5-6`) adds no user message. On `stop_reason == "pause_turn"` it has already appended the response content as an assistant message, so it moves straight to the next request:

```python
for _ in range(MAX_SUBAGENT_TURNS):
    # stream the request, then: response = stream.get_final_message()
    messages.append({"role": "assistant", "content": response.content})
    if response.stop_reason == "pause_turn":
        continue
```

The `continue` consumes one iteration of `MAX_SUBAGENT_TURNS`, the cap on requests per subagent. Pauses therefore count toward the limit, and a subagent that uses up every iteration returns "(subagent hit the turn limit before finishing)".